TAMKO Building Products, a roofing shingle manufacturer, tried Claude on a small scale before giving it to everyone. As Chairman and CEO David Humphreys told Anthropic, a test group of ten people received Claude late in the year before the interview, and within weeks they had moved nearly all of their daily work to it. TAMKO then rolled Claude out company-wide in January. According to the customer story, active Claude users grew from 26 to 503 after that rollout, which is more than half the company.